A training coordinator's team wants every finished class recording pulled down automatically, and the contractor building it would rather start from a full working flow than from scattered endpoint descriptions.

In the Zoom plugin for Claude, published in anthropics/knowledge-work-plugins, the `build-zoom-rest-api-app` skill includes five complete examples:

- Meeting Lifecycle (`examples/meeting-lifecycle.md`) follows Create → Update → Start → End → Delete with webhook events.
- User Management (`examples/user-management.md`) shows CRUD (create, read, update, delete) for users, paginated listing and bulk operations.
- Recording Pipeline (`examples/recording-pipeline.md`) downloads recordings via webhooks plus the API.
- Webhook Server (`examples/webhook-server.md`) is an Express.js server with CRC validation and signature verification.
- GraphQL Queries (`examples/graphql-queries.md`) covers queries, mutations and cursor pagination.

Webhooks are real-time event notifications that Zoom sends to a server. The contractor would begin with Recording Pipeline and pair it with Webhook Server to receive those events.